**`server.registerTool(name, config, handler)` in the MCP TypeScript SDK v1**

`registerTool` is the method that adds a tool to an MCP server in the Node/TypeScript MCP Server Implementation Guide, part of the mcp-builder skill in Anthropic's anthropics/skills repository. The guide covers v1 of `@modelcontextprotocol/sdk` and is meant only for projects that already depend on v1. The call takes three arguments: the tool name, a config object with `title`, `description`, `inputSchema` and `annotations`, and an async handler function. The guide's full sample registers a made-up tool called `example_search_users`, shortened here:

```typescript
server.registerTool(
  "example_search_users",
  {
    title: "Search Example Users",
    description: `Search for users in the Example system by name, email, or team.`,
    inputSchema: UserSearchInputSchema,
    annotations: {
      readOnlyHint: true,
      destructiveHint: false,
      idempotentHint: true,
      openWorldHint: true
    }
  },
  async (params: UserSearchInput) => {
    // handler logic
  }
);
```